**Reference: the second package needed to list models on Amazon Bedrock**

Installing an Anthropic SDK for Amazon Bedrock's `bedrock-runtime` endpoint doesn't always cover Anthropic's example that lists the available models. In five languages that example also relies on AWS's Bedrock client, which is installed separately.

| Language | Anthropic SDK for Bedrock | AWS client for the listing example |
|---|---|---|
| TypeScript | `npm install @anthropic-ai/bedrock-sdk@0` | `npm install @aws-sdk/client-bedrock` |
| C# | `dotnet add package Anthropic.Bedrock --version 0.14.1` | `dotnet add package AWSSDK.Bedrock` |
| Go | `go get github.com/anthropics/anthropic-sdk-go/bedrock` | `go get github.com/aws/aws-sdk-go-v2/service/bedrock` |
| Java | `com.anthropic:anthropic-java` and `com.anthropic:anthropic-java-bedrock` | `software.amazon.awssdk:bedrock` |
| Ruby | `gem "anthropic", "~> 1.0"` and `gem "aws-sdk-bedrockruntime"` | `gem "aws-sdk-bedrock"` |

The middle column installs the last major version before API version `2026-10-21`, which Claude models numbered 4.6 or lower don't support on Bedrock. Several rows carry further conditions.

In Java, both Anthropic artifacts stay on major version 2. Gradle expresses that as `2.+`, and Maven as `[2.0.0,3.0.0)`.

C# has two conditions. A project that also references the `Anthropic` package keeps it below version 13. In addition, `Anthropic.Bedrock` 0.14.1 is unable to use the region in the AWS configuration file, so the `AWS_REGION` environment variable has to be set.

Ruby's two AWS gems have similar names and are easy to confuse. `aws-sdk-bedrockruntime` is part of the basic Gemfile, while `aws-sdk-bedrock` is the addition for the listing example.